`directory` and `file` are two of the `type` values for a `user_config` field, an install-time setting in an MCPB manifest. Both render native OS pickers. The manifest reference of the `build-mcpb` skill, in the `mcp-server-dev` plugin, recommends them over free-text paths for UX and validation.

```json
"rootDir": {
  "type": "directory",
  "title": "Root directory",
  "description": "Directory to expose to the server.",
  "default": "${HOME}/Documents"
}
```